**My thinking was that a scheduled deployment might get around the file restriction, since I'm not creating the session by hand. Can a scheduled run on my self-hosted environment include an uploaded CSV as a `file` resource?**

No, scheduling doesn't change the rule. In Claude Managed Agents (beta), scheduled deployments that target a self-hosted environment follow the same resource rule as sessions on that environment: `memory_store` resources are supported, while `file` and `github_repository` resources are not.

A self-hosted session can still have its own input files, such as your CSV. The route for that is staging the files for the session instead of attaching them as resources.